`--wait --timeout 30m` ends the server chart upgrade command for self-hosted Claude Managed Agents on Kubernetes when the database is larger than a few gigabytes. The added timeout makes Helm wait for the database migration. Run the command from the new archive's top directory:

```bash
helm upgrade cma-server kubernetes/server/chart --namespace cma-server -f cma-server-values.yaml --wait --timeout 30m
```

Deployments that use autoscaling are an exception. The usual `helm upgrade` doesn't start servers that were stopped for the upgrade, so follow the two steps for autoscaled servers to start them.